**Claude Opus 5.6 gains, listed by starting model**

Claude Opus 5.6 brings three capabilities whose newness depends on the model you migrate from:

- **Context window:** 1M tokens in place of 200k, with no beta header, when coming from Claude Opus 4.5 or 4.1.
- **Browser use tool:** supported for tasks inside webpages, when coming from Claude Opus 4.7, 4.6, 4.5 or 4.1.
- **Progress updates:** written by the model itself during long agentic tasks, when coming from Claude Opus 4.6, 4.5 or 4.1.